For a seminar on the economics of AI, a graduate student wants a public statement of how much more computing capacity a lab was lining up compared with what it had already used. Anthropic made one on December 3, 2024, about Project Rainier, the cluster of hundreds of thousands of Trainium2 chips that it was building with AWS.

Anthropic said the cluster "will deliver more than five times the computing power (in exaflops) used to train our current generation of leading AI models." The student should cite it with three qualifications. It is Anthropic's own forward-looking claim about a cluster still being built. The figure is a ratio measured in exaflops and stated as a lower bound of more than five times. The baseline is the computing power used to train the leading models Anthropic had as of December 2024.